Daniel, a backend developer, can see his team's catalog recorded in a Claude Code file, yet none of the add-ons from it work. He wants to know why something registered is being skipped.

The catalog is a plugin marketplace, and the file is `~/.claude/plugins/known_marketplaces.json`. Claude Code runs checks on each entry every time it reads that file. When an entry fails one, the marketplace and the plugins installed from it stop loading, and Claude Code reports `Marketplace "<name>" is added but ignored`.

He can read the reason in two places. In the shell:

```shell
claude plugin list
```

This reports each affected plugin with a line naming the reason and the fix. Inside a session, the `/plugin` **Errors** tab ends the line after the reason and shows the fix on the line under it. Before v2.1.286, the reason appeared only in the debug log.